**Our ops team wants to know what lands on them if we self-host the Claude Managed Agents sandbox. What's the list?**

With a self-hosted sandbox in Claude Managed Agents (beta), your team runs the worker, the program that executes the agent's bash and file tool calls. You operate the hosts it runs on, harden them, set their network limits, and look after the environment key that the worker authenticates with. On Claude Platform on AWS and Claude Models on Google Cloud (Anthropic managed), the worker uses the platform's credentials in place of that key.

What the sandbox can reach over the network is governed by your own network policy. Mounting files and GitHub repositories becomes your job, as does the sandbox lifecycle. Anthropic manages those last two in a cloud environment.